Linked billing shifts payment for the Claude usage inside a developer's product to each customer's own Claude organization. It is a beta feature on the Claude API. Customers can't link until the developer has set up the app once in the Claude Console. That setup produces a client ID, client authentication, an operator service account (the only account allowed to bill linked customers), and a default workspace, where requests made with a customer's own access token run. The developer also decides during setup whether the app gets refresh tokens.